The "Other ideas backlog" in the examples bank of Anthropic's launch-your-agent skill holds five Claude Managed Agents ideas that, as of the file's 2026-06-14 collection date, were not yet validated against an official example. The skill is told not to offer them in its interview menu. They are inbox triage (bucket emails, draft replies, never send), competitive / market watch (weekly cited digest of competitor changes), support-ticket / review summarizer (cluster by root cause, top-3 fixes), research-to-brief (one question → decision-ready brief with sources), and investor update drafter (monthly metrics + notes → update draft).